**If I point Claude Code at the OS certificate store only, it will never touch its own bundled certificates, right?**

Almost. This command makes Claude Code trust the operating system's certificate store in place of the Mozilla Certificate Authority set that ships with it:

```bash
export CLAUDE_CODE_CERT_STORE=system
```

There is one exception: when the OS store holds no usable certificates at all, Claude Code uses the bundled Mozilla set anyway.

The opposite choice is also available. To trust only the bundled Mozilla set and leave the OS store out, run:

```bash
export CLAUDE_CODE_CERT_STORE=bundled
```

Set either value before you launch Claude Code. With the variable unset, the default is `bundled,system`, which trusts both sources.